A Claude Consumption Unit (CCU) is a unit of measure that exists solely for Marketplace Platform invoicing. On platforms such as Claude Platform on AWS and Claude in Microsoft Foundry, usage is invoiced in CCUs rather than per million tokens (MTok). The price of one CCU is fixed at $0.01 USD, which means 100 CCU represents $1.00 USD of fees owed, after any discounts have been applied.